**Does my Cloud KMS key for Claude have to be in a US region? And should it be hardware-backed or software?**

A US region isn't required. A Google Cloud KMS key used for Claude's customer-managed encryption keys (CMEK) can be in any Cloud KMS location. The choice does affect speed: `us-east5` and `us-central1` give the lowest latency.

For the protection level, Anthropic strongly recommends HSM. In the Google Cloud console, select **HSM** under **Protection level** when creating the key. With the gcloud CLI, pass `--protection-level=hsm` to `gcloud kms keys create`. Software protection is also available, and you get it by leaving that flag out of the command.